**YAML is YAML, right? I figure `+500`, `0500`, or a bare `30` for a delay will all parse fine on my self-hosted Claude Managed Agents server.**

The server's formats are stricter than that. An integer is plain digits with no sign, leading zero, or underscore, which rules out `+500` and `0500`. A duration is a number with a unit, such as `30s`, `5m`, or `1h`, so a bare `30` doesn't fit.

```yaml
server:
  max_connections: 500
  shutdown_delay: 30s
```

Text has its own trap. In the settings file, put quotes around text that looks like a number or boolean, as in `"0123"`. Without them the server might not start, or Helm might change the value and report no error.